Humach, a customer experience provider that uses Claude in Amazon Bedrock, aimed to let its human agents take on more complex customer interactions. It expected this shift to bring higher job satisfaction, longer agent tenure and better customer experience. The Claude case study on Humach adds context for the aim: in a time of global service shortages, effective customer self-service was key to preventing undesirable call experiences and customer dissatisfaction.